Only one endpoint group in the Claude Managed Agents (beta) rate limits lists a concurrency cap: 5 requests in flight at once. The same group has the lowest per-minute rate, 60 requests per organization, compared with 300 for creates and 600 for other operations on Agents, Sessions and Vaults. A script that fans out parallel calls has to respect both numbers. The group with these caps on every operation is Environments.